**The engineer I boosted for last night's incident only ever had our Claude Enterprise default limit. How do I put things back the way they were?**

Delete the override you created. With the Spend Limits API, the rollback depends on what the member had before the raise:

- **No per-user override before:** remove the temporary one with `DELETE /v1/organizations/spend_limits/{spend_limit_id}`. The member goes back to inheriting their group, seat-tier or organization default, and is unlimited if none exists.
- **An override of their own before:** restore the spend limit you recorded ahead of the raise by setting it again with `POST /v1/organizations/spend_limits`.

Your engineer is the first case. Run the rollback when your incident system marks the incident closed. Both calls need an Enterprise Admin API key with the `write:spend_limits` scope.